**Zero drops may mean nothing was tested**

A measurement run that shows no dropped thinking blocks does not prove that a Claude API harness keeps its history intact. If the slice holds only opening requests, turns too short to have produced thinking, or traffic from code that removes thinking before resending, the API had no block to compare with the conversation preceding it. The number that exposes this is the count of replayed thinking blocks, and each preserved-thinking measurement should look at it first and at drops second.